`ANTHROPIC_API_KEY` has to be unset everywhere your code runs before the Claude SDK and the `ant` CLI stop using the API key it holds. As long as the variable is set, both ignore a CLI sign-in and Workload Identity Federation. After removing it, confirm which credential the CLI has switched to:

```bash
ant auth status
```